Finding out which customers have not paid, and how old their invoices are, takes a single command for QuickBooks or Xero users who have the Windsor.ai for Finance plugin in Claude. The output covers unpaid and overdue invoices by customer and age, and the command is:

```
/overdue-invoices
```